# Field notes for a help desk: reading Claude Code's managed settings refusals

Managed settings are the policy an organization deploys for Claude Code. When they stop a session, the text of the message points to the cause. These notes cover three tickets.

**The message lists providers.** An opening such as `Your organization's managed settings allow Claude Code to use: Anthropic API, Amazon Bedrock.` comes from an `allowedProviders` list. Either the session's API provider is absent from it, or the endpoint isn't pinned as the entry requires. A user may meet this at startup, ahead of a login, or on the session's next contact with the API.

**The message names a model and `deniedModels`.** The deny list blocks the default model along with every fallback, and Claude Code exits:

```text
Claude Code can't start: your organization's managed settings block the default model (claude-opus-5-5) in "deniedModels", and none of the models they allow can be used as the default instead. Ask your administrator to update "deniedModels" or "availableModels".
```

**The message says `Managed settings document could not be parsed as a JSON object`.** Ask for the text in front of it, which names the failed source: a path to `managed-settings.json` or to a drop-in file under `managed-settings.d`, the macOS `per-user managed preferences` or `device-level managed preferences` profile, or the Windows value `Registry: HKLM\SOFTWARE\Policies\ClaudeCode\Settings`. Running `claude doctor` shows the same error, as do interactive sessions, `claude -p`, Agent SDK sessions, background sessions and most subcommands. A schema problem in a document that does parse never produces this particular error.